**Showing users which tool Claude picked**

People waiting on an agent that uses tools may have no sign of what it is doing. A developer working with Anthropic's Messages API can fill that gap by showing them the tool that Claude selected before the final answer is ready. The way to do this is to stream the response. When the complaint about an agent is that users can't tell what is happening during the wait, streaming is the matching fix.